Gate agents at an airline ground-handling firm were working through a turnaround checklist with Claude in Slack when the session they were using ended and a new one took over. The timestamp matches a merge that triggered the developer's add-on sync.

This is a known effect of updating the plugins of a Claude Tag Bundle, the object that gives Claude tools in the Slack channels and workspaces it's attached to. An update can end a running session in a channel that uses the Bundle and start a new session in its place, interrupting the work under way.

The Claude Tag API call in question, part of a beta for Claude Enterprise organizations, is `client.beta.organization.claude_tag.bundles.plugins.update` in the Python SDK. Running it outside busy shifts, instead of on every merge, makes it less likely to cut into a turnaround.